Each quarter, a platform engineer at an online sheet-music store tightens S3 policies by hand, and the bucket holding Claude data is next on his list. He should skip it. Once the Terraform file for Enterprise Frontier Safeguards (EFS) has been applied, the bucket configuration, bucket policy, key policy, roles and role policies must not be edited. A reapply uses the same region and values; only `review_expiry_days` may change, plus `transcripts_expiry_days` if Anthropic gives another number.

Older setups carry a further risk. The file must never be applied in a directory where an older file was applied. Current role names contain 20 characters made from the IDs and bucket name. If the Terraform outputs show names without them, such as `anthropic-efs-ingest`, an apply would delete those roles and cut off Anthropic's access. He should leave such roles alone and contact Anthropic.